**Which identifiers a vault credential lookup needs in the Claude API**

Fetching a stored credential from a vault takes two pieces of information: which vault holds it and which credential is wanted. The Claude API expects both as strings inside the URL path. The vault's identifier goes in `vault_id`, and the credential's unique identifier goes in `credential_id`. Together they are the path parameters of the beta Retrieve a Credential endpoint, `GET /v1/vaults/{vault_id}/credentials/{credential_id}`.